A no-code builder lets shop owners configure their own sales assistant through a form with boxes for instructions, a summary and custom labels. The developer needs length checks on those boxes.

Each box maps to an optional field of `agents.create()` in Claude Managed Agents. `system` is the system prompt that defines the agent's behavior and holds up to 100K characters. `description` describes the agent in up to 2048 characters. `metadata` stores arbitrary key-value pairs, with a maximum of 16 pairs, 64 characters per key and 512 characters per value. A TypeScript SDK example:

```ts
const agent = await client.beta.agents.create({
  name: "Bike Shop Assistant",
  model: "claude-opus-5-6",
  system: "You help customers choose bicycles.",
  description: "Sales assistant for a bike shop.",
  metadata: { shop: "downtown" },
});
```

`name` and `model` remain the required fields.